**Q: My understanding is that Lawstronaut only covers statutes, and only for a handful of places. Is that right?**

No, its stated coverage is wider on both counts. According to Lawstronaut's listing in the Claude marketplace, the Lawstronaut MCP server (a Model Context Protocol server that the plugin connects to Claude) gives access to material across 170+ jurisdictions. Legislation is just one of the content types named. The listing also names regulations, case law, regulatory guidance, enforcement actions and legislative history, and it ends that list with "and more," so those six types are not presented as the complete set.